`has_more` and `next_page` sit next to the `data` array of records at the top level of a Claude Code Analytics API response, and together they drive pagination. Send the first request, with `limit` if a particular page size is wanted. While `has_more` is `true`, put the `next_page` value in the `page` parameter of the following request. Stop once `has_more` is `false`. The last page ends like this, with its records omitted:

```json
{
  "data": [],
  "has_more": false,
  "next_page": null
}
```